Reviewing a week of transcripts from an autonomous agent that maintains a Shopify-style storefront codebase, an engineer lists five annoyances. Each matches a prompting pattern for Claude Fable 5.1:

- One tool call per turn: ask it to batch independent calls.
- A whole file rewritten for a small change: tell it to prefer targeted edits.
- Unrequested fixes, extensions or extra committed test files: keep changes and tests to what the task asks for.
- A lead agent idling while subagents (its helper agents) run: let the lead keep working.
- A turn that ends early, or asks permission for work already requested: prompt it to finish the whole task.

For batching, this sentence goes at the end of the current request:

```text
First privately list what you need next; then request every item that doesn't depend on another's result in this one response.
```